**Structured outputs keeps JSON field names consistent**

Structured outputs, a Claude API feature, fixes a common problem with JSON requested only in the prompt: Claude, such as Claude Opus 5 (`claude-opus-5`), might pick different field names from one reply to the next. Using it takes three steps. List the fields in a JSON schema, which names each field and its type. Send that schema in the request's `output_config` parameter. Finally, check `stop_reason` in the response to confirm that Claude finished the reply before the app reads the JSON.